An advisor who says "save whatever Advisor Center needs" without being asked has consented to having holdings saved as a portfolio in the analytics platform. So has one who answers yes to the save request, chooses the new-save option, takes up Step 6's comparison offer, or agreed in the same manner while running /pre-meeting earlier in the same conversation. What these share is that the advisor said it themselves, in that conversation. This is the agreement test in Step 2b of portfolio-rebalance-review, a skill in Claude for Financial Advisors from Anthropic.